**I assumed that any new tool definition wipes out the Claude prompt cache. Doesn't that happen whenever tool search finds a deferred tool?**

Discovery through tool search leaves the cache intact. Tools deferred with `defer_loading` are kept out of the system-prompt prefix from the start. When one is found through tool search, the Claude API appends its definition inline in the conversation history as a `tool_reference` block. Nothing in the prefix changes, so prompt caching is preserved.

Your assumption does hold for modifying tool definitions, which invalidates the entire cache: tools, system and messages. Deferred loading avoids that because the discovered definition arrives in the conversation history and the cached prefix stays as it was.